**Does the Nextflow skill in Anthropic's bio-research plugin cover every nf-core pipeline?**

It does not. The nextflow-development skill's current implementation supports three pipelines: rnaseq for gene expression, sarek for variant calling and atacseq for chromatin accessibility. Its disclaimer describes the skill as a prototype example that demonstrates how to integrate nf-core bioinformatics pipelines into Claude Code for automated analysis workflows. The three supported pipelines are meant to serve as a foundation, one that enables the community to expand support to the full set of nf-core pipelines.